**Reminders before an attestation runs out**

*I want to ping control owners ahead of expiry. Is there a timestamp for it, and which time zone is it in?*

The field is `review_date`, on `org_security_control_attestation_updated` activities in the Compliance API's Activity Feed. It is the attestation's end date: an ISO 8601 date, not a timestamp, naming the UTC day on which the attestation is due to end. It is absent when the attestation was saved with no end date or was cleared.

```python
from datetime import date

raw = activity.get("review_date")
due = date.fromisoformat(raw) if raw else None
```

Schedule reminders from that stored date. Not every end date that arrives gets an activity, so a job that waits for an expiry event can miss some.